HIPAA organizations on Claude Platform can still send some trace information to their observability platform: exporting metadata is allowed for them. This allowance is different from HIPAA eligibility. The feature involved, OpenTelemetry API tracing, which emits spans for model requests and for tool use that the Claude API runs, is not HIPAA eligible.